Two kinds of Claude artifact can't be shared outside your organization by link. The first is an artifact that connects to other websites. The second is an artifact with an uploaded file whose check is either still running or has failed. For both kinds, the sharing choice that is ruled out is "Anyone with the link," which is otherwise offered under Who has access on Pro, Max, Ultra, Team, and Enterprise plans.